An internal communications writer at an architecture practice has drafted an announcement that reads, "Ask our new AI assistant anything!" A pilot user points out that this describes something else entirely.

The product being launched is Claude Cowork. It works with a user's files, tools and browser and hands back finished work, which is a different experience from asking Claude questions. Work on local files, desktop applications or the browser requires the Claude Desktop app.

Every launch message should reinforce the delegation model: Claude Cowork produces deliverables, not just answers. Users describe a task, provide context and tools, define what good looks like, and come back to finished work. The writer's revised draft could show an architect describing a fee proposal, supplying past proposals as context, stating the format expected, and returning later to a completed document.